Admins who want people to choose a tag value from a set list, or who want a tag filled in before a Cowork project is created, have both options in Claude Desktop on third-party clouds. With a client tag, for example, the admin can supply the list of clients to pick from and can make the tag a requirement for creating a project. Both settings belong to the beta feature Anthropic calls Cowork usage tags.